**Collectors, IdPs and IP-configured hosts behind the Claude apps gateway's proxy**

A collector or identity provider (IdP) that listens on the gateway pod's loopback can't be addressed by a `localhost`-style name once the Claude apps gateway leaves hostname resolution to its forward proxy. Assign it an address reachable from the proxy. Check the proxy's allowlist too: internal collectors and hosts entered by IP address belong on it, along with all other destinations the gateway calls. These requirements come with proxy-only egress, enabled by `CLAUDE_GATEWAY_PROXY_IS_EGRESS_BOUNDARY=1` on v2.1.277 or later.